**Our deploy pipeline polls S3 for new files under `slab/` and passes when it sees one. Worked for the first workspace. Can I reuse it for the five others sharing that bucket?**

No, it would pass without proving anything. In Enterprise Frontier Safeguards (EFS, in beta), new objects under `slab/` or `safeguards-data/slab/` confirm a change to customer-owned storage only when no other workspace already sends data to the bucket. Once your first workspace writes its Sealed Safety Data there, fresh objects don't show that the change for another workspace took effect.

The bucket's **Active** status doesn't help either, and neither does reading the workspace back through the Admin API. For each further workspace, ask your Anthropic account team before you send real traffic through it.